Inside a commercial greenhouse, a Go agent asks a sensor tool for humidity and soil readings all day, and Claude advises on watering. Morning readings are useless by afternoon, yet they ride along in every request.

Clearing old tool results, a beta context edit in the Claude API, addresses this. With the Anthropic Go SDK, `BetaMessageNewParams` gets the beta `anthropic.AnthropicBetaContextManagement2025_06_27` and the edit below, then goes to `client.Beta.Messages.New`:

```go
Betas: []anthropic.AnthropicBeta{anthropic.AnthropicBetaContextManagement2025_06_27},
ContextManagement: anthropic.BetaContextManagementConfigParam{
    Edits: []anthropic.BetaContextManagementConfigEditUnionParam{
        {OfClearToolUses20250919: &anthropic.BetaClearToolUses20250919EditParam{
            Trigger:      anthropic.BetaClearToolUses20250919EditTriggerUnionParam{OfInputTokens: &anthropic.BetaInputTokensTriggerParam{Value: 30000}},
            Keep:         anthropic.BetaToolUsesKeepParam{Value: 3},
            ClearAtLeast: anthropic.BetaInputTokensClearAtLeastParam{Value: 5000},
        }},
    },
},
```

`Trigger` and `ClearAtLeast` are expressed in input tokens, and `Keep` in tool uses. The numbers 30000, 3 and 5000 are example values that the greenhouse team replaces with its own. The compaction beta `compact-2026-01-12` does not enable this edit.